**Is custom code the only way to get a screenshot after every batch?**

*A teammate says we have to patch our computer use handler to append images to the last result. I'd rather not touch it.*

Patching the handler is one option, and prompting is the other. In the computer use tool (`computer_toolset_20260801`), a batch action is a group of desktop calls that Claude returns in a single response. You can instruct Claude, in the system prompt, to close each such group with a `screenshot` call. Your handler then returns the image as that call's ordinary result.

Your teammate's approach works at the application level: if a batch ends on something else, the code attaches a screenshot as an extra `image` block on the last `tool_result`. Choose the prompt if you want to leave the handler unchanged.